**Q: I never configured a timeout, so I figure a stuck Claude API request from Python would hang forever. True?**

No. The Anthropic Python SDK applies a default request timeout of 10 minutes even when you set nothing. On timeout, the SDK raises `anthropic.APITimeoutError`. It also retries timed-out requests according to `max_retries`, the setting that controls the retry count, whose default is 2.

If 10 minutes is too long for your application, give the client a shorter limit as a float in seconds:

```python
import anthropic

client = anthropic.Anthropic(timeout=20.0)
```

To stop the SDK from retrying, set `max_retries=0` on the client, or for one call through `with_options()`.